**Worked example: two git worktrees and one repository in Claude Code 2.1.98**

A developer keeps a linked git worktree, which is a second working directory attached to the same repository, and uses Claude Code 2.1.98 in both places.

She starts in the linked worktree. Her status line command receives JSON input from Claude Code, and that input now contains `workspace.git_worktree`, a field set whenever the current directory is inside a linked git worktree. The changelog lists the field under both 2.1.97 and 2.1.98. She also uses `refreshInterval`, the status line setting from 2.1.97 that re-runs the command every N seconds.

To label the session, her `UserPromptSubmit` hook supplies `hookSpecificOutput.sessionTitle`, an output that version 2.1.94 added for setting the session title. That release also brought support for the `keep-coding-instructions` frontmatter field in plugin output styles.

Her task is to edit a Cedar policy file. Because 2.1.97 added syntax highlighting for `.cedar` and `.cedarpolicy` files, the policy appears highlighted. She runs in `NO_FLICKER` mode and presses `Ctrl+O` to toggle the focus view from the same release, which shows her prompt, a one-line tool summary with edit diffstats, and the final response.

Later she is working in the repository's other worktree and wants the earlier session back:

```bash
claude --resume
```

Since version 2.1.94, `--resume` resumes a session from another worktree of the same repository directly. Before that improvement, it printed a `cd` command instead.